**What happens to my account once the free months from the Claude for Open Source Program run out? I already pay for a plan, and my co-maintainer is on the free one.**

The complimentary Claude Max subscription ends when the 6-month period is over, and Anthropic emails each participant before that happens. What follows depends on the plan you had. Because you had a paid plan, it resumes at your prior plan and rate unless you cancel. Your co-maintainer had no paid plan, so that account returns to the free plan. If you don't want your earlier paid plan to start again after the six months, you need to cancel it.